**Is there a special header or separate login for the Access Transparency transparency log? Our Compliance API calls already work.**

Then you have the pattern already. Requests to the transparency log (beta) authenticate the way every Compliance API request does: put your Compliance Access Key in `x-api-key` and include the `anthropic-version` header. The Compliance API must be enabled for your organization, and the key needs the `read:compliance_activities` scope.

This curl command fetches the latest checkpoint, the signed statement of the log's current size and root hash:

```bash
curl --fail-with-body -sS \
  "https://api.anthropic.com/v1/compliance/transparency_log/checkpoint" \
  -H "x-api-key: $ANTHROPIC_COMPLIANCE_ACCESS_KEY" \
  -H "anthropic-version: 2026-10-21"
```